# Decision guide: which Claude Code model setting do you need?

Claude Code has several keys with "model" or "effort" in the name. Find the goal, then check the scope, which is the set of files where the key is accepted. "Any file" covers the user file `~/.claude/settings.json`, the project file `.claude/settings.json`, the local file `.claude/settings.local.json`, and the managed settings an organization deploys.

| Goal | Key | Scope |
| :- | :- | :- |
| Start Claude Code on a different model | `model` | Any file |
| Translate model IDs to a provider's IDs, such as Bedrock ARNs | `modelOverrides` | Any file |
| Control the list in the `/model` picker | `modelPicker` | User or managed |
| Put a ceiling on the effort level | `maxEffortLevel` | Any file |
| Keep saved values per model | `modelSettings` | Any file |
| Report spend at contracted rates | `modelPricing` | Managed |

**Starting model or picker list?** The `model` key changes what a session opens with. The `modelPicker` key shapes the menu: which models appear, the order they appear in, and the labels they carry. A repository's project or local file cannot hold `modelPicker`.

**Two ways to cap effort.** Reach for `maxEffortLevel` when the cap should cover every model, or be set model by model, on every provider. `modelSettings` can also cap the effort of one model, and it additionally keeps a saved effort level or auto-compact window for each model.

**Spend figures that differ from your contract.** `modelPricing` replaces list price with the organization's contracted rates when Claude Code reports spend. Only managed settings can supply it, so an individual developer has to ask whoever deploys those settings.